# Anatomy of a Create Skill Version request

Create Skill Version is a beta method of the Claude API that adds a new version to a skill that already exists. A skill, for this method's purposes, is a directory of files with a SKILL.md file at its root. The call is `POST /v1/skills/{skill_id}/versions`, and a request to it has three parts: a path, headers and a body.

**The path.** One value is filled in, `skill_id`. It is a string that uniquely identifies the skill receiving the new version. The format and length of skill IDs may change over time, so a program should pass the ID along as it was received and avoid assuming a fixed pattern.

**The headers.** Three headers are defined for this method, and each one is optional:

| Header | Type |
|---|---|
| `anthropic-version` | string |
| `anthropic-beta` | array of AnthropicBeta values |
| `anthropic-workspace-id` | string |

**The body.** The request body is form-data, sent with `Content-Type: multipart/form-data`, and it is not a JSON document. Its parameter is `files[]`, an array of files holding the files to upload for the skill.

Two rules govern what goes into `files[]`. Every uploaded file must be in the same top-level directory, and the upload must include a SKILL.md file at the root of that directory. A set of files spread over two top-level directories breaks the first rule. A set whose only SKILL.md sits in a subdirectory breaks the second.